**Re-running a Claude Code cloud setup script after a fix**

*Fixed my setup script. How do I get it to run again? And is it different for my scheduled job that failed to start?*

For an ordinary Claude Code cloud session, start a new session once the cause of the failure is fixed. That makes the environment's setup script run again.

Your scheduled job is handled differently. If the thing that failed to start was a run of a cloud scheduled task (work automated on a schedule, via API call, or in response to GitHub events), go to that task's detail page and click **Run now** instead of starting a new session.